`cma.anthropic.com/sandbox-node` is the key used to reserve Kubernetes nodes for self-hosted Claude Managed Agents sandboxes that run under `runc`, the standard container runtime. Every sandbox node receives it twice. The label is `cma.anthropic.com/sandbox-node=true`, and the taint is `cma.anthropic.com/sandbox-node=true:NoSchedule`. The taint keeps other pods off the node, which supports the requirement that these nodes host sandboxes alone and run no other workloads.